**`invalid_grant` on a second `billing:attribution offline_access` approval leaves the connection intact (Linked billing, beta)**

`invalid_grant` is what the code exchange returns when a customer whose connection already holds `billing:attribution offline_access` approves that same pair again. In Claude Platform's Linked billing beta, this result does no damage: the connection between the customer's Claude organization and your user profile stays as it was. The error does mean that no new OAuth tokens come from the exchange. To obtain them for such a connection, unlink the customer and have them link again.